**What `SKILL.md` holds and what the prompt holds**

`SKILL.md`, the instruction file at the core of a Skill on the Claude Platform, holds the procedure, so the user prompt can be a single line. In a status report generator, the Skill is packaged ahead of time with the rules for sections, tone, how to summarize, and how to handle blockers. The activity log is not part of the Skill. It is just a string passed in when the `messages.create` request is made.